**Q: We want Claude off everywhere in Slack except the channels our review board signs off on. What's the order of operations?**

Start in claude.ai, then move to the Claude Tag API (beta, Claude Enterprise plans):

1. An Owner opens the **Slack** page in Claude Tag settings and turns off the switch at the top of the **General** tab. The switch at the top of Claude Tag settings is a different one, and it turns Claude off in approved channels too.
2. The Owner resets every workspace and channel that has its own setting, since those stay on.
3. Your approval system sets up each approved channel with `enabled` set to `true`.

These steps don't fully cover one-to-one DMs, channels with guests, or shared channels, which need further steps.